Mei-Lin, a technical writer, keeps her documentation in git and sometimes uses worktrees, which are extra working folders attached to branches. Her team deletes branches on the server once they merge, yet the local copies and a few of those folders linger on her laptop.

The `/clean_gone` command in Anthropic's Commit Commands Plugin for Claude Code cleans up local branches that have been deleted from the remote repository:

```bash
/clean_gone
```

It lists all local branches to find those with [gone] status, the marker for a branch deleted remotely. It removes any worktrees associated with those branches first, and only then deletes the branches. Regular branches and worktree branches are both handled. At the end it reports what was removed, or tells her that no cleanup was needed.

If it finds nothing she expected, running `git fetch --prune` updates remote tracking.